A Claude Cowork project created from the renewal folder keeps a team's reference material attached to its renewal risk audit, specifically the scoring rubric and the tracker of executive commitments. Dropping the team's own definitions of red, yellow, and green into the project makes the resulting risk scores match the way the forecast call already talks about accounts.